**The delay between EFS approval and active features**

Seconds is the usual wait, and a few minutes is possible, between Anthropic approving a customer for Enterprise Frontier Safeguards (EFS) and that customer's four features turning `active`. This timing applies to a customer whom the platform offering EFS on Claude Platform has marked. A check made immediately after approval may therefore find features that are not `active` yet. Their statuses are read from `programs.efs.features` on the customer's user profile.